Trimming a shell wrapper for an invoice PDF generator, a developer deletes two arguments that looked optional. Both have a job in the session behind the Claude API's bash tool (`bash_20250124`), where the application owns the process that runs Claude's commands. They should go back into the Python `subprocess.Popen` call:

```python
process = subprocess.Popen(
    ["/usr/bin/env", "-u", "ANTHROPIC_API_KEY", "-u", "ANTHROPIC_AUTH_TOKEN",
     "-u", "ANTHROPIC_IDENTITY_TOKEN", "/bin/bash"],
    stdin=subprocess.PIPE,
    stdout=subprocess.PIPE,
    stderr=subprocess.STDOUT,
    start_new_session=True,
    text=True,
)
```

`stderr=subprocess.STDOUT` folds error messages into the normal output stream, so each one appears at the point where it occurred. `start_new_session=True` gives the shell a process group of its own, which lets a timeout kill every child process it spawned. The option only makes that cleanup possible; the timeout itself is separate code the application must add.